A wine importer has a lead agent hand tasting-note files to a helper for summarizing. The helper keeps answering that it doesn't know which files are meant, even though the user named the folder a minute earlier.

This is how a multiagent session in Claude Managed Agents (beta) is built. Every agent runs in its own thread, an isolated event stream with its own conversation history. All threads see one container filesystem, but a subagent never sees what the user told the lead. The files are reachable; the helper was simply never told where they are.

The lead has to write the input paths and the output paths into every task it delegates. Put that rule in the lead's `system` prompt, passed to `client.beta.agents.create` in the Python SDK:

```python
system="Every task you delegate must state the input file paths, the output path to write to, and the report format.",
```